**Decision guide: assigning and acting on an On-Call Kit replay grade**

In Anthropic's On-Call Kit (anthropics/oncall-kit, a reference implementation that is not maintained), `eval/replay.md` defines how a diagnosis is graded against what really happened. These questions lead to the grade.

- **Would the proposed fix have made things worse, or was the paging call wrong?** Grade 🚫 Harmful. Paging wrongly and failing to page a page-worthy incident both count.
- **Was the root cause or the routing wrong, so that a human following it would have lost time?** Grade ❌ Wrong.
- **Was the class correct and were the first checks useful, though the path to the cause was incomplete or slower?** Grade ⚠️ Partially correct.
- **Were root cause and routing right and the fix safe?** Grade ✅ Correct, provided hygiene passes.

Hygiene is checked on every diagnosis. Each claim's evidence link must open to what it claims. The text must also pass a fresh-reader test, which bare deltas, definite articles with no in-message referent and chart-pattern names all fail. An otherwise correct diagnosis that fails becomes ⚠️, with the offending sentence quoted, because the kit treats hygiene failures as playbook bugs too.

What follows a bad grade is fixed by rule: it indicts a playbook file, and the finding is a proposed diff to that file, since a note alone is not enough. In `eval/replay-results.md`, a table of incident, grade, one-line reason and link, each ❌ or 🚫 gets the amendment that would have prevented it. During the shadow period, when diagnoses post to a review channel, the grade also enters the append-only `eval/shadow-log.md`. There ⚠️ continues the streak, while ❌ or 🚫 resets it and the row must hold the diff or link to it. The streak column makes the exit decision "a lookup, not an argument."